Sort each piece of configuration into one of two piles before deploying self-hosted Claude Managed Agents. Options such as the listen address or the log format are settings. Anything that serves as a credential goes in the other pile, and it reaches the server as an environment variable or through the identity that the cloud has attached to the host machine. Only the first pile belongs in the server's single YAML settings file, which must hold no credentials at all.